At a catering company, Odile pastes free-form order emails into Claude and wants each one turned into the same two fields for her database. She has no function for the model to call and supposes that tools are irrelevant to her.

Tools in the Claude Messages API serve two purposes. They support workflows that run client-side tools and functions, and more generally they help whenever you want the model to produce a particular JSON structure of output. Odile can define a tool whose `input_schema` is the record she needs:

```json
{
  "name": "record_order",
  "description": "Record the dish and the number of guests from a catering order.",
  "input_schema": {
    "type": "object",
    "properties": {
      "dish": { "type": "string" },
      "guests": { "type": "number" }
    },
    "required": ["dish", "guests"]
  }
}
```

When the response includes a `tool_use` block for `record_order`, its `input` object is the structured data that she stores.